**Choosing a deduplication key for repeated list walks**

Suppose a nightly job reads the Compliance API's local sessions for a Claude Enterprise organization and matches rows by user and start time. A long-lived session can then be stored twice. As its oldest Claude API calls pass the retention period, the earliest-retained-call timestamp, `created_at`, moves forward, while the last-call timestamp, `updated_at`, stays tied to the most recent call (both are UTC). After all of its calls age out, the session drops from the results. The key that matches a session across runs is `id`.